**I build my own `ClientOptions` in C# and want to change it from a key to a token later. What's the safe order?**

Clear the old value before you assign the new one. In v13 of the Anthropic C# SDK, which uses API version `2026-10-21`, a client's credential is one of `ApiKey`, `AuthToken` or `ClientOptions.Credentials`. Setting a second while another is in place throws an `ArgumentException`. A `null` value isn't counted as a credential, so set `ApiKey` to `null` first and then set `AuthToken`. The same rule covers object initializers:

```csharp
// Throws an ArgumentException in v13
AnthropicClient client = new() { ApiKey = apiKey, AuthToken = token };

// Works
AnthropicClient client = new() { AuthToken = token };
```